The `quickdesign` skill is published in the GitHub repository anthropics/claude-plugins-community. It teaches Claude how to plan and execute AI media generation through the `quickdesign` command-line interface (CLI). That CLI wraps QuickDesign's hosted models: Seedance 2.0 R2V and I2V, Kling, Sora 2, Nano Banana, GPT Image and video upscale. With it, a Claude session can produce videos and images directly from Bash, and it does not need to manage API keys, polling or storage upload.